**`postgres_url` with a throwaway container for Claude apps gateway development**

`postgres_url`, the required field of the `store` block in `gateway.yaml`, tells the Claude apps gateway where its PostgreSQL database is. During local development it can point at a disposable Postgres container. This command starts one, published on `127.0.0.1` port `5432`:

```bash
docker run --rm -p 127.0.0.1:5432:5432 -e POSTGRES_HOST_AUTH_METHOD=trust postgres
```

Treat this setup as a local development convenience only, not as the database for a deployed gateway.